A travel-booking assistant drives a browser that your server runs, and you aren't sure which tool results need to describe the open tabs. Filling in a date changes nothing about them, while clicking "Search flights" changes the page's title and address.

With the browser use tool (`browser_toolset_20260801` on the Messages API), your application reports tabs in a `browser_state` content block inside the `tool_result`. Successful results of the tab-management members (`new_tab`, `switch_tab`, `close_tab` and `list_tabs`) consist of exactly that block. On every other member it is optional.

Send it when the set of open tabs changed, the active tab changed, a tab's title or URL changed, or you have `state_changes` (side effects such as an opened tab or a download) to report. Whenever you send it, `tabs` lists every open tab, including the unchanged ones.